**Decoded my managed identity token and `ver` says `1.0`. Does that matter for Claude API federation, or is it just metadata?**

It matters. A `ver` of `1.0` marks a v1.0 Microsoft Entra token, and Workload Identity Federation (WIF) settings written for v2.0 tokens don't carry over unchanged.

One difference is a claim name: v1.0 tokens put the client ID in `appid`, where v2.0 tokens use `azp`. An Anthropic federation rule that matches on a claim the token does not carry never passes, so a rule on `azp` rejects v1.0 tokens even when the ID is correct.

Check the issuer too. `issuer_url` must equal the token's `iss` exactly, and `https://login.microsoftonline.com/<TENANT_ID>/v2.0` is what v2.0 tokens carry. The Claude Console wizard's **Token issuer** selector defaults to v1 for tenants whose registrations emit v1.0 tokens.